To measure how much impact a webinar had, or to pass its results into other workflows, a user needs data from the sessions once they are over. Attendance, chat and contact data from sessions that have already taken place can be pulled into Claude with the Livestorm plugin, as described on its Claude marketplace listing.